Whether an analytics agent returns a correct answer depends on context and on verification rather than on code generation, according to Anthropic. In this view, generating the code is not where the accuracy problem lies. The claim is one of the stated topics of the Claude Code article "How Anthropic enables self-service data analytics with Claude", which Anthropic released in June 2026 to share best practices with data teams working with LLMs.